Removing summarized history from a Claude API conversation is sometimes the developer's job and sometimes the API's. When the developer takes out the summarized messages and puts the returned summary block at the front of `messages`, the feature in use is compaction on demand. When the response is simply appended in the normal way and the API itself discards everything preceding the block, it is compaction at a token threshold. Each of these features is in beta.